**My company already has a commitment with Anthropic. Where do we buy Tenable Hexa AI, and can that commitment count toward it?**

Tenable Hexa AI, the agentic AI engine of the Tenable One Exposure Management Platform, is available through Claude Marketplace. Your Anthropic commitment can count toward the purchase, with two qualifications. You have to be eligible, and what you can apply is a portion of the commitment. The Claude Marketplace listing states it as, "If you're eligible, you can put a portion of your Anthropic commitment toward your purchase." It directs buyers to contact the team to find the right path for their organization.